**Q: Just started using group policies in the Enterprise Admin Console for Claude Code. If I fill in a field in a group's policy, does it add to the organization's setting or overwrite it? I mostly care about giving one group an extra plugin marketplace.**

For most console fields, the value in a group's policy replaces the organization-wide value for that group. **Plugin marketplaces** has another option that fits your case: a policy can add marketplaces to the organization-wide list for its group, so the group keeps the organization's marketplaces and gains the extra one.

The JSON on the **Claude Code** page follows separate rules. There, lists such as `permissions.deny` add together across the organization and the policy.